**The Zoom plugin's `/webhook` handler example**

The `app.post('/webhook', ...)` handler in the partner-built Zoom plugin for Claude is a Node.js example of Zoom webhook URL validation, the check of an endpoint during setup. It tests for the `endpoint.url_validation` event, hashes the token with `WEBHOOK_SECRET_TOKEN`, returns `plainToken` and `encryptedToken` as JSON, and sends status 200 for other events.

```javascript
const crypto = require('crypto');

app.post('/webhook', (req, res) => {
  const { event, payload } = req.body;
  
  if (event === 'endpoint.url_validation') {
    const hashForValidation = crypto
      .createHmac('sha256', WEBHOOK_SECRET_TOKEN)
      .update(payload.plainToken)
      .digest('hex');
    
    return res.json({
      plainToken: payload.plainToken,
      encryptedToken: hashForValidation
    });
  }
  
  // Handle other events...
  res.status(200).send();
});
```